Kwame runs a recipe app in which cooks can fix a typo in their question while a lookup is running. Each correction crashes the conversation, and he would rather get an answer than an error.

On Claude Sonnet 5.5, thinking blocks from extended thinking are bound to everything earlier in the conversation, so an edited question leaves the old block stale. The Claude API setting `thinking.block_binding.prefix_mismatch_behavior` accepts `"drop_block"` for this case. The request then succeeds: the API discards the stale block and reports the removal in the response's `input_transformations`. In the Python SDK, sent with `betas=["thinking-binding-controls-2026-08-01"]` on `client.beta.messages.create`:

```python
thinking = {
    "type": "adaptive",
    "display": "summarized",
    "block_binding": {"prefix_mismatch_behavior": "drop_block"},
}
```

There is a cost. Claude Sonnet 5.5 carries on without the reasoning it did before the tool call, so an unchanged history remains the correct approach wherever Kwame can keep one.